`GET /v1/organizations/spend_limits/effective` is the Spend Limits API endpoint that returns the spend limit applying to each Claude Enterprise member. It works well as the second step when deciding whose limit to adjust. The first step is the cost endpoint of the Usage and Cost Analytics API, which reports organization spend over a date range and can group that spend by member. Once the cost report has identified the members worth examining, the effective endpoint shows the cap each one has. The Spend Limits API serves Claude Enterprise organizations only, not Claude Platform (Claude Console) organizations.